The Claude API gives a developer's own code access to two things: Claude models and Claude Managed Agents, the managed agent infrastructure. It follows a RESTful design and is served from `https://api.anthropic.com`. Using it requires a Claude Console account, from `https://platform.claude.com/`, plus some way to authenticate. The Console includes a playground at `platform.claude.com/playground` for a first trial in the browser.